**Review instructions** and **Use as is** are the two ways to accept a project's instructions after importing the project from Claude for Government Web (the web app) into Claude Desktop. **Review instructions** lets you edit and save them, while **Use as is** accepts them unchanged. The project's page shows a notice that the instructions came from an import, and Claude doesn't follow them until you accept them. Claude Desktop versions earlier than 1.25927.0 follow imported instructions straight away.